**Q: What does Task 4 of the initiating-coverage skill actually produce?**

Task 4 is Chart Generation. It belongs to the initiating-coverage skill in the equity-research vertical plugin of Anthropic's GitHub repository anthropics/financial-services. Its purpose is to generate 25-35 professional financial charts for the report that the skill builds. The deliverable is a set of image files: the charts come out as PNG or JPG files at 300 DPI. The step-by-step instructions for this stage are in the skill's reference file `task4-chart-generation.md`. Putting the charts into the report is a separate step, handled by Task 5 (Report Assembly).